**Q: What has to be in place before the Admin API lets me set up my own bucket for Enterprise Frontier Safeguards? I'd like a checklist before I write any code.**

The requests that set up External Storage (customer-owned storage) return an error unless all of these hold:

- Your organization has access to Enterprise Frontier Safeguards, which is in beta.
- The request sends the beta header.
- If you authenticate with an access token, it has the `org:admin` scope.

A missing header looks different on the attach and detach requests: they say that `inference_data_privacy` isn't a valid field. Should you see that message with access granted and the header in place, contact your Anthropic account team.